Let running sessions finish on their old system prompt and tool list, and give the slimmer version only to sessions that begin after the release. That is the preferred rollout on the Claude API when the harness supports it. Pushing the edit to live sessions instead restarts each one's prompt cache and, on models running the preserved-thinking check on the conversation as sent, invalidates thinking blocks in its history. The rule applies to any progressive-disclosure change, meaning an edit to `system` or `tools` that defers context, such as moving a manual behind a tool.